`control` and `action` are two fields of a Security posture activity (`org_security_control_attestation_updated`) in the Compliance API Activity Feed. `control` names a security control, meaning one recommended setting or practice. `action` reports what happened to that control's attestation, which is a person's recorded statement about the control. In this excerpt, `attested` means that a control with no attestation received one.

```json
{
  "control": "directory_sync_enabled",
  "action": "attested"
}
```